The `client.beta.sessions.threads.*` methods in the Python SDK for Claude Managed Agents (beta) follow two argument patterns. `.list` takes only the session ID. `.retrieve`, `.archive`, `.events.list` and `.events.stream` each act on one thread (an agent's isolated event stream within the session), so they take the thread ID first and the session as the `session_id` keyword.

```python
client.beta.sessions.threads.list(session_id)
client.beta.sessions.threads.retrieve(thread_id, session_id=session_id)
client.beta.sessions.threads.archive(thread_id, session_id=session_id)
client.beta.sessions.threads.events.list(thread_id, session_id=session_id)
client.beta.sessions.threads.events.stream(thread_id, session_id=session_id)
```

The `.retrieve` call corresponds to `GET /v1/sessions/{sid}/threads/{tid}`.